Credentials of type `mcp_oauth` that are kept in a Claude Managed Agents vault can be refreshed in the background. This has been possible since May 6, 2026, in Anthropic's managed agent harness, which had launched in beta that April. The `mcp_oauth` type is the one that gained support on that date, and the capability is called vault credential background refresh.